**Where does the computer-use-best-practices demo put its cache breakpoints, and how can I tell they're working?**

In this quickstart from Anthropic's claude-quickstarts repository, `loop.py` sets two breakpoints, which are markers telling the API how far the cacheable part of a request extends. One goes on the system prompt. The other goes on the final tool-result block of the most recent user turn. Both use this value:

```
cache_control: {"type": "ephemeral"}
```

On the following call, the API can serve everything up to that breakpoint from cache, which costs less than uncached input and has noticeably lower latency. To check the result, read the `[usage]` line printed each turn: it shows `cache_read` against `in`, so you can follow the hit rate as the run proceeds.